Sending one workspace's spans to more than one place is possible in the Claude API. If an organization registers two OpenTelemetry destinations and both cover the same workspace, each gets that workspace's spans for as long as it stays enabled. A workspace therefore doesn't have to be assigned to a single receiver. This overlap is part of how workspace coverage is defined for telemetry destinations, through the `TelemetryDestinationWorkspaces` type.